# Worked example: a first-time user connects a notes product

Priya has no account with a notes product and adds its connector in Claude. The product supports signing in with Claude, a beta feature. She clicks **Continue with Claude**, so Claude's authorization request reaches the product's server with `idp_hint=claude`. The server saves the request at 10:00 under a random value and uses that value as `state` in its own sign-in request to `auth.claude.com`.

**10:01.** Priya approves on Claude's approval page and returns. The server retrieves the saved request using its `state`, checks `iss` on the callback, exchanges the code, and validates the ID token. A search by `sub`, her identifier for this app, finds nothing, and neither does the follow-up search by email address. Had the address matched, she might have needed to log in first.

**10:02.** The server presents its privacy policy and its own terms, then creates the account. It resets sessions at login, so it copies Claude's request into the new one.

**10:03.** One brief sign-up step follows in that browser session. It's short on purpose: Claude's request lasts only 30 minutes.

**10:04.** The permission screen, where she allows a client to access her account, lists the client's name, the host of its `redirect_uri`, and her account's email address. The server shows it despite the hint, because anyone could have typed that parameter into a URL.

**10:05.** She allows access. Five minutes is inside the limit, so the server redirects to the `redirect_uri` from Claude's request with an authorization code and Claude's `state`. It answers with 303. A 302 would also do, while a 307 would pass her form's contents to the client.